Code Review, the Claude feature that reviews GitHub pull requests on Team and Enterprise plans, takes a small set of actions on the pull request itself. It posts comments, posts a check run named **Claude Code Review**, and resolves comment threads that it opened earlier. It can also react with 👀 to a comment command, which is a request such as `@claude review` written as a pull request comment.